**Q: Which delegate protocols does the Zoom Contact Center iOS SDK have? I searched the Zoom plugin's reference for an app "Lifecycle" delegate and got no match on the name.**

A: The iOS reference map in the contact-center skill of the Zoom plugin for Claude (partner-built, in Anthropic's knowledge-work-plugins repository) lists three delegate protocols:

- `ZoomCCServiceDelegate`
- `ZoomCCChatServiceDelegate`
- `ZoomCCAppLifecyleDelegate`

Spelling explains the failed search. The map writes the third name with "Lifecyle", without the second "c" of "Lifecycle", so the string to look for is `ZoomCCAppLifecyleDelegate`. The SDK headers packaged in the iOS SDK zip are among the primary references that the map names for the SDK.